`filename:` and `content_type:` are the arguments of `Anthropic::FilePart.new` that set how a file is described when the Anthropic Ruby SDK uploads it to the Claude API. Use the class to control the file name, the content type, or both. The resulting object becomes the `file:` value of `anthropic.files.upload`. In the code below, `"..."` stands in for your content type.

```ruby
anthropic = Anthropic::Client.new
file = Anthropic::FilePart.new(File.read("/path/to/file"), filename: "/path/to/file", content_type: "...")
file_metadata = anthropic.files.upload(file: file)
```